Two contractors, Dmitri and Amara, use Claude Code through Amazon Bedrock in different clients' AWS accounts. On Claude Opus 5.6, Dmitri's requests go through, while Amara's are refused.

The difference is each account's Amazon Bedrock data retention setting. Dmitri's client turned data retention on earlier in order to use Claude Fable. His requests therefore work, and his prompts and responses are retained from the moment Claude Code starts using Opus 5.6.

Amara's client has data retention turned off, and neither Anthropic nor AWS has confirmed that account for zero data retention. Under those two conditions together, Amazon Bedrock rejects requests to Claude Opus 5.6. The client can make the model usable by turning on the `aws_review` retention mode in each AWS Region it uses, a mode in which AWS can review prompts and responses. AWS GovCloud (US) follows separate guidance.